Get User Profile on Claude Platform on AWS fetches a user profile, the record of an entity a platform serves, from the regional host `aws-external-anthropic.$AWS_REGION.api.aws`. The curl request is signed with AWS SigV4 using an access key ID and secret access key, and it sends a session token in `x-amz-security-token` and a workspace ID in `anthropic-workspace-id`.

```bash
curl https://aws-external-anthropic.$AWS_REGION.api.aws/v1/user_profiles/$USER_PROFILE_ID \
    -H 'anthropic-version: 2026-10-21' \
    --aws-sigv4 "aws:amz:$AWS_REGION:aws-external-anthropic" \
    --user "$AWS_ACCESS_KEY_ID:$AWS_SECRET_ACCESS_KEY" \
    -H "x-amz-security-token: $AWS_SESSION_TOKEN" \
    -H "anthropic-workspace-id: $ANTHROPIC_AWS_WORKSPACE_ID"
```